**Troubleshooting: the activity log says `Task()` where `Agent` was expected**

*Applies to:* the Claude Cookbook chief of staff notebook, built on the Python `claude_agent_sdk` package and configured for Claude Opus 5.5 (`claude-opus-5-5`).

*Symptom.* The notebook teaches delegation through the Agent tool, the tool that hands specialized work to a subagent (a separate agent with its own instructions, tools and context). Its subagent example sets `allowed_tools=["Agent"]`. Yet the recorded log of the final combined run contains this line:

```
πŸ€– Using: Task()
```

*Explanation.* `Task` and `Agent` are the same tool. It was called Task before claude-agent-sdk 0.2, and the old name is still accepted. A `Task()` entry therefore marks the moment the main agent delegated to a subagent.

*Checking the rest of the run.* In that recorded run, the tool calls came in this order:

1. Two `Glob()` calls, then four `Read()` calls, by the main agent.
2. One `Task()` call, the delegation.
3. One `Bash()` call and three more `Read()` calls.
4. One `Write()` call, which saved the report.

*Seeing more detail.* The text log lists tool names only. For a fuller view, pass the messages that `send_query()` returned to the notebook's visualizer:

```python
from utils.agent_visualizer import visualize_conversation

visualize_conversation(messages)
```

This helper comes from the notebook's `utils.agent_visualizer` module, and it is called after the run finishes. It displays an HTML timeline of the conversation, where task descriptions and prompts for subagent delegations are shown.